Downgrade routing, where a Claude API conversation is sent to an older model that cannot read the newer model's thinking blocks, forces a product decision under preserved thinking. If those turns need the earlier reasoning, the conversation stays on the model that produced it, and the product changes models only when one conversation ends and another begins. If those turns need the older model, the product accepts that they run without the newer reasoning. Both options are routing decisions, and the history is left as it is in either one.